Near the end of a confidentiality agreement from a distributor, a commercial counsel at a food company finds that one place's law applies, disputes are heard somewhere unrelated, and both sides must arbitrate.

Governing law and jurisdiction is the tenth screening area in `triage-nda`, a skill in Anthropic's legal plugin that has Claude pre-screen an NDA (non-disclosure agreement). It sets three checks. The jurisdiction should be a well-established commercial jurisdiction. Governing law and jurisdiction should be consistent, meaning in the same or related jurisdictions. A standard NDA should have no mandatory arbitration, because, in the skill's words, "Litigation is generally preferred for NDA disputes."

The distributor's draft misses the consistency and arbitration checks. The plugin's default playbook examples reflect U.S. positions (Delaware, New York, California), and teams under other legal systems must customize `.claude/legal.local.md` before relying on its analysis.